The volunteer coordinator of a neighborhood book club has a script that schedules the monthly Zoom discussion and emails the members. The script receives two links each time, and she needs to know which one belongs in the invitation.

The one to send is `join_url`. According to the REST API skill in the partner-built Zoom plugin for Claude, part of Anthropic's knowledge-work-plugins repository, the `join_url` that typically comes back when a meeting is created through the Zoom REST API is for participants. They use it to join with Zoom clients or web join links.

The other link, `start_url`, is for the host, so it does not fit a message addressed to members. She changes the email template to insert the `join_url` value, and members follow that link to join the discussion as participants.